Jonas, an analyst, can send most of his Claude artifacts to partners, yet one refuses to go out even though his Enterprise organization has both External sharing and Email invitations outside your organization turned on. On Claude Team and Enterprise plans, two kinds of artifacts stay inside the organization regardless of those settings:

- artifacts that connect to other websites
- artifacts with an uploaded file that is still being checked or didn't pass the check

Jonas should look at whether his artifact fits either description. He had suspected its use of connected apps, but that isn't a barrier. Other artifacts, including docs and artifacts that use connected apps or ask Claude questions, can leave the organization when the two settings allow it.